All 50 languages of Claude's voice mode can be used when Claude translates a spoken conversation between two people sharing a phone. According to Anthropic's changelog entry of December 17, 2026, subscribers on the Pro, Max, and Ultra plans get this capability on iPhone and Android, where it is in beta. The feature is called live translation.